**Claude Marketplace: Agents and Products**

Claude Marketplace has a page titled "Agents and products" that lists software built by Anthropic's partners and powered by Claude. The products shown there include Chainguard, Checkmarx, CrowdStrike Charlotte AI, Cyera, Doppel, Rubrik Code Guardian, Runlayer, Tanium Cloud, Tenable Hexa AI, and Tines 3B. A product reaches the page after its maker submits it and Anthropic's team reviews it for eligibility. Anthropic lists Claude-powered products built for the needs of enterprise customers.

Customers have two ways to pay: Claude Marketplace purchases and linked billing. Linked billing, which is in beta, has Anthropic bill the customer directly for the Claude usage inside a partner's product. This passage concentrates on the other route, the Marketplace purchase.

A Marketplace purchase draws on an organization's Anthropic commitment. An eligible organization that holds such a commitment can direct a portion of it toward eligible agents and products from participating partners. Three conditions sit inside that sentence: the organization must be eligible, the product must be eligible, and only a portion of the commitment can be applied. Since the money comes out of budget the organization has already approved, the buyer does not need to file a new budget request.

Buying through Claude Marketplace is in limited preview. To learn whether it qualifies, an organization either selects "Request to buy" or contacts its Anthropic account team.